**Q: Before I pitch this internally, I'd like to hear from someone who handles rollouts. Has any company commented on the Claude Enterprise model router?**

Dan Powell, Head of Platform at Tourplan, was quoted in Anthropic's December 14, 2026 announcement of the router, which appears in the model picker as Auto and chooses among Claude Haiku 5.5, Sonnet 5.5 and Opus 5.5. Powell said: "From a rollout perspective, the new model router takes away a decision we'd otherwise have to train every user on. Staff get the right model for the job without having to think about it."